**Worktree creation and reuse in Claude Code 2.1.309**

Worktree creation and reuse were changed in Claude Code 2.1.309 so that git no longer fetches objects on demand. This holds in ordinary clones, and in partial clones that have a Bash sandbox configured. A partial clone of that kind fetches the objects first.